**Finding out what to fix on a bucket**

For an explanation of why your bucket did not pass verification for Claude on Google Cloud's Agent Platform, read the `message` text, which states the problem and tells you the change to make when the fix is yours. Beside it, `check` names the failing check, and `role` is set when the check concerns an account that Anthropic uses to reach the bucket. In the Claude API's beta data controls response, these three fields form a `BetaGoogleManagedProjectStorageFailedCheck`, the entry type of `failed_checks`.